`skills[].url` in the Claude Office add-in's bootstrap response needs CORS configured on the storage bucket, not on the URL. A presigned URL authenticates the request but does not grant CORS. The claude-for-msft-365-install bootstrap guide says this case "bites hardest", because the usual checks all pass: `curl` works since it ignores CORS, the signature is valid and the object exists. The skill still doesn't load in the add-in.